**We're about to switch on Resumable Messages for a service that uses web search. Anything to change in the pause handling beforehand?**

One thing needs updating. A Claude API turn that uses server tools such as web search can stop with `pause_turn` when the server-side loop runs long. Ordinarily you continue by passing the paused response back. For a request that enables Resumable Messages, a beta feature, you continue the `pause_turn` response with its resumption token. Have your handler read that token and supply it on the continuation, because a continuation request that enables Resumable Messages and carries no token can return a 400 error.